Building, modernizing and operating software and digital platforms for enterprises is the work that one Claude Marketplace service partner describes as its own. It says it brings together five areas for the job: AI, data, cloud, automation and digital engineering. The partner is Accion Labs, a Select-tier firm that labels itself an AI-led Innovation Engineering company.